To ask a person about anything that presses keys while letting other desktop actions through, test two things: whether the tool is one of the three keyboard tools, and whether the input carries `text`, as a click, scroll or drag may. If either holds, show the tool name and the escaped JSON input. Plain clicks pass unasked, so extend the rule if applications can send, pay or delete. In the Anthropic TypeScript SDK's beta computer toolset, this logic is a `confirm` function taking a `BetaComputerConfirmContext`.

```ts
import type { BetaComputerConfirmContext } from '@anthropic-ai/sdk/helpers/beta/toolsets';

const escape = (ch: string) => `\\u{${ch.codePointAt(0)!.toString(16)}}`;

async function confirm(ctx: BetaComputerConfirmContext): Promise<boolean> {
  const keyboardTool = ['type', 'key', 'hold_key'].includes(ctx.member);
  const pressesKeys = 'text' in ctx.input && !!ctx.input.text;
  if (!keyboardTool && !pressesKeys) return true;
  const shown = JSON.stringify(ctx.input, null, 2).replace(/[^\n -~]/gu, escape);
  return askUser(`Allow ${ctx.member}?\n${shown}`); // askUser is your own prompt
}
```